The reorder-policy skill in Anthropic's StockPilot workshop (Code with Claude 2026, W5) relies on three other skills. It takes `lead_time_days` from whichever supplier is chosen through the supplier-selection skill. It uses the notify-templates skill to write escalations. From the forecasting skill it takes `forecast_qty`, `confidence` and `flags`, under a condition: those three values are fetched only if the task looks forward more than 14 days or mentions a promo or season.